Stream events in the Claude API are the individual messages Claude sends when streaming is enabled, and their types arrive in order. MessageStart comes first, followed by ContentBlockStart. ContentBlockDelta comes next and repeats, since it carries the chunks of generated text. ContentBlockStop follows the deltas, then MessageDelta, and MessageStop is last.